Anthropic support can resolve a problem with one Claude API call more quickly when the ticket identifies that exact call. The identifier is unique to each response and looks like `req_018EeWyXxfu5pfWkrYcMdjWG`. Find it in the `request-id` response header or, when the call failed, in the `request_id` field of the error body. For tickets about Claude Platform on AWS, cite that same `request-id`, even though it is the secondary of the two IDs there.